**I generate product descriptions in bulk with Claude Fable 5.1. Short prompts, long answers, so nearly all my spend is output. Is there any discount that touches that part?**

Yes, use the Batch API. Batch API requests are 50% off, and on Claude Fable 5.1 the discount covers output tokens as well as input tokens. The base prices of $10 per million input tokens and $50 per million output tokens become $5 and $25.

Suppose one run uses 500k input tokens and 3 million output tokens. At base prices it costs $5 + $150 = $155. Sent as Batch API requests, the same token counts cost $2.50 + $75 = $77.50, and most of that saving comes from the output side.